A reporter checking figures for a story on people who build apps without coding wants one audience number for Replit, the software creation platform whose AI agent is powered by Claude. Anthropic's Replit case study gives two. Its headline figure is "50 million+ users" building software in natural language, and it says the Claude-powered agent grew Replit's audience to more than 50 million people building applications without coding skills. The outcome section of the same case study, however, says Replit's natural-language platform now serves more than 40 million users, even though that section's heading speaks of 50 million. A careful reporter would quote 50 million+ as the headline claim, attribute it to the case study, and mention that the lower figure of more than 40 million also appears there.